Consistent quality across projects is the outcome Anthropic attributes to writing a team's design decisions down in a form that Claude can load. Those decisions might be the company's design system, particular component patterns, or UI conventions specific to an industry. Once encoded, Anthropic said on November 12, 2025, they are an asset the whole development team can reuse and a piece of organizational knowledge that persists and scales. The vehicle is a custom Skill, a document of instructions and domain knowledge tailored to the team's needs.